For an evening class on writing instructions for AI models, the developer of a course platform wants a real, full-scale example to show students. His first idea is to coax the text out of the assistant on claude.ai by asking it to repeat its standing instructions, then paste whatever comes back into the lesson.

No coaxing is needed. Those standing instructions are called a system prompt, and the one that Claude Opus 5.6 uses on claude.ai and the Claude apps is published at https://platform.claude.com/docs/en/release-notes/system-prompts/claude-opus-5-6.

The developer links to that page from the lesson and labels it precisely: it is the prompt for Claude Opus 5.6, and it is the one used on claude.ai and the Claude apps. Students who want advice on getting good results from the model have a separate prompting guide for Claude Opus 5.6.